**`client.Beta.Organization.Get` (Anthropic Go SDK, beta)**

`client.Beta.Organization.Get` calls GET /v1/organizations/me and returns two values, `*anthropic.BetaOrganization` and an error. Its only argument is a `context.Context`. Unlike beta methods such as `client.Beta.Tunnels.Get`, which take an ID string and a params struct, this one accepts neither an organization ID nor any params.

```go
org, err := client.Beta.Organization.Get(ctx)
```